For a quick preflight check or a debugging pass on a Zoom Video SDK for Web integration, a 5-minute checklist is available in the Zoom plugin for Claude, a partner-built plugin hosted in anthropics/knowledge-work-plugins on GitHub. The plugin's video-sdk/web skill, which covers custom browser video sessions rather than embedded Zoom meetings, includes that checklist as `RUNBOOK.md`.